The host `api.proxymail.qa` is the address that the Proxy Mail QA plugin's connector connects to. In the Claude marketplace, the plugin's "What's included" list shows this connector first, ahead of the six skills for testing and troubleshooting an app's emails, and it appears there under the name Proxymail Qa.